**A test run that has no output yet isn't a success, so in Rust do I start from the error constructor and tack on a running status?**

No. Start from the ordinary result on the call itself, then set the status:

```rust
call.result("...").status(ToolResultBlockParamStatus::Running)
```

Replace `"..."` with a short note, such as "Started the tests of api. They are still running." With async tools on the Claude Messages API, this block tells Claude that the work is under way, and your application sends a second `tool_result` for the same call once the tests finish.

The Rust SDK's `error_result()` is the wrong base because it sets `is_error`, and a `tool_result` block can't have both `is_error` and `status`.